Oluwaseun builds an agent that migrates old configuration files for a hospitality software vendor. It runs on the Agent SDK, and a few companion scripts call Claude Code from the command line. He would like to choose for himself the point at which these long sessions compact.

The control for this is the auto-compact window, the size that decides when a session compacts. As long as he has not set it, both Agent SDK sessions and sessions run with `claude -p`, Claude Code's non-interactive mode, use `auto`, a size that Anthropic tunes per model.

To opt out of `auto`, Oluwaseun sets the auto-compact window in his Claude Code settings. Because `auto` is the default only when no window has been set, his own value then takes its place. Leaving the setting alone keeps the size tuned for each model.